**What goes at the very top of an incident report from the legal plugin's `/brief` skill?**

In `/brief incident` mode, the brief skill in Anthropic's legal plugin (in the knowledge-work-plugins repository on GitHub) fills in a template that opens with a title and two header lines:

```
## Incident Brief: [Topic]
**Prepared**: [timestamp]
**Classification**: [severity assessment if determinable]
```

The title names the incident, and "Prepared" carries a timestamp. "Classification" gives a severity assessment, but only if one can be determined. You start this mode with `/brief incident [topic]`. It is meant for developing situations that need immediate legal attention, such as data breaches, litigation threats, regulatory inquiries and IP disputes.